Build with tools that Claude understands well: this was Anthropic's suggestion to teams in its April 2026 article on agent harness design. Bash served as the example. Although it was not designed for building agents, Anthropic said Claude knows how to use it and improves with it over time. The supporting evidence was a 49% score on SWE-bench Verified in late 2024, state of the art at that point, achieved with just bash and a text editor tool for viewing, creating and editing files. The model behind that score was Claude 3.5 Sonnet.